The new credential is on the clipboard, copied from the dashboard seconds ago, and a print shop's developer needs to get it into Kubernetes so Claude keeps reaching the job-queue server.

This shop runs an MCP tunnel on Claude Platform (research preview), installed with the Anthropic Helm chart without programmatic access, so its tunnel token lives in a Secret the developer manages. Once **Rotate token** has been clicked in the Console, two commands finish the job. The first overwrites the `mcp-tunnel-token` Secret, keeping the required key `tunnel-token`. The second restarts the Deployment so the new token is applied.

```bash
kubectl -n mcp-tunnel create secret generic mcp-tunnel-token \
  --from-literal=tunnel-token='eyJ...' --dry-run=client -o yaml | kubectl apply -f -
kubectl -n mcp-tunnel rollout restart deploy/mcp-tunnel
```

Replace `eyJ...` with the real token. Run both without delay: the previous token is already invalid, and any pod restarting with it before the rollout completes cannot reconnect.